Four kinds of material are grouped together as things an entry in the GitHub repository anthropics/claude-code-playground must not contain: customer data, internal metrics, internal benchmarks and evaluation results. A contributor confirms their absence ahead of submitting the entry as a pull request. That confirmation is one of the checkboxes in the repository's pre-flight checklist, kept at `_template/PREFLIGHT.md`.